# Earnings Update and Initiation Report Compared

Anthropic's financial-services repository on GitHub includes the earnings-analysis skill, part of the earnings-reviewer agent plugin. The skill writes earnings updates and sets them apart from initiation reports. An earnings update analyzes one quarter's results for a company already under coverage, while an initiation report covers the complete company. The skill states the differences this way:

| Aspect | Earnings update | Initiation report |
|---|---|---|
| Length | 8-12 pages | 30-50 pages |
| Words | 3,000-5,000 | 10,000-15,000 |
| Tables | 1-3 summary | 12-20 comprehensive |
| Figures | 8-12 | 25-35 |
| Turnaround | 1-2 days | 3-6 weeks |
| Scope | Quarterly results | Complete company |
| Focus | What's new | Everything |
| Company background | Brief mention | 6-10 pages |
| XLS model | Optional | Required |

Size is the first contrast. The longest update, at 12 pages and 5,000 words, stays well below the shortest initiation report, at 30 pages and 10,000 words. Tables differ in kind as well as number, since the update's are summaries and the initiation report's are comprehensive.

Time and scope form the second contrast. An update is finished in 1-2 days and addresses what is new in the quarter, whereas an initiation report takes 3-6 weeks to cover everything.

Supporting material is the third. The update, whose readers already know the company, mentions background only briefly, against 6-10 pages in an initiation report. An XLS (spreadsheet) financial model is mandatory for initiation and optional for an update.